Before sharing her Claude Code plugin, an open-source maintainer needs to record what it is called, who wrote it, where its code lives and how it is licensed. That information goes in the manifest, `.claude-plugin/plugin.json`. The standard plugin example in the plugin-structure skill (plugin-dev plugin, repository anthropics/claude-plugins-official) shows a sample with eight fields: `name`, `version`, `description`, `author`, `homepage`, `repository`, `license` and `keywords`. Two are not plain strings: `author` is an object with `name` and `email`, and `keywords` is an array of strings. She can use the sample as a template and replace its values with her own.

```json
{
  "name": "code-quality",
  "version": "1.0.0",
  "description": "Comprehensive code quality tools including linting, testing, and review automation",
  "author": {
    "name": "Quality Team",
    "email": "quality@example.com"
  },
  "homepage": "https://docs.example.com/plugins/code-quality",
  "repository": "https://github.com/example/code-quality-plugin",
  "license": "MIT",
  "keywords": ["code-quality", "linting", "testing", "code-review", "automation"]
}
```